`plugin_warnings` lists the plugins that have warnings in a Claude Plugins API plugin marketplace validation report, one entry per plugin, each with a `name` and a `warnings` array. Every warning carries a stable `error_code`, and more codes may be added. Its `message` says what the warning is about, such as what would be left out and why, and what to do, if anything. The Plugins API requires Claude Enterprise without HIPAA readiness enabled. An entry, with placeholder `name` and `message`:

```json
{
  "name": "name",
  "warnings": [
    {
      "error_code": "marketplace_sync_zipball_symlink_dangling",
      "message": "message"
    }
  ]
}
```